**Macs managed by an MDM other than Intune**

Suppose an organization enrolls its Macs in a non-Intune MDM (mobile device management) system and has a Conditional Access policy that requires a compliant device. Brokered Microsoft Entra ID sign-in from Claude Desktop on 3P, which runs through the operating system's identity broker, still depends on each Mac being marked compliant in Intune in line with that policy. The route for reporting compliance to Intune and Entra is the partner device-compliance integration.